A developer for an event-planning assistant is writing the handler that runs when a client's approval state changes. His draft treats every state other than approved the same way: end the retention arrangement and wipe the client's eligibility flag.

Claude Platform calls for different handling of two results for a marked zero data retention (ZDR) customer. The value comes from `programs.efs.status`, because ZDR shares its mark with Enterprise Frontier Safeguards (EFS).

- `rejected`: stop ZDR, remove the customer's mark, and treat them as a customer without EFS, whose requests go through the workspace without EFS.
- `pending` after it was `active`: stop ZDR. Removing the mark isn't part of this case.

Detecting the second case means comparing with the earlier status, so the handler should remember it. Stopping ZDR means moving the client's requests for models under the platform's ZDR terms to 30-day retention.